A travel agency's trip planner asks Claude, in one request, to read a customer's wish list, pick cities, schedule each day and write a friendly summary. Some plans come back without the schedule, and others merge it into the summary. The developer's fix so far has been to add more warnings in capital letters to the same prompt.

On Claude Platform, the technique that fits a complex task needing consistent output is prompt chaining. The single large prompt is replaced by several prompts, and each one is responsible for a smaller, consistent subtask. For the planner that could mean four prompts: extract the customer's wishes, choose the cities, build the daily schedule, and write the summary. Every prompt then covers one subtask only, which reduces inconsistency errors when the workflow runs at scale.